By round 40 of a job, a supplier-vetting agent for a coffee importer has appended the same sentence 40 times: "Cite the document behind each claim." The developer worries that the model is reading a wall of duplicates and starts sketching code to keep only the newest one.

That code is unnecessary when the reminders are turn-scoped system messages, meaning `role: "system"` messages with `clear_at: "next_user_message"` in the Claude Messages API (beta, header `mid-conversation-system-clear-at-2026-08-21`). The model receives only the copies placed after the last user message, and a message holding only `tool_result` blocks counts as one. In round 40, one copy reaches the model. The other 39 are cleared: they remain in `messages`, deliver no text and cost no input tokens.

Leave every earlier copy where it is instead of removing it. One model-specific caution applies: Claude Sonnet 5.5 might ignore a reminder sent after every tool result, so it should get them less often.